A developer building a live chat widget for a language-learning app has written a parser for SSE (server-sent events) streams. He is adding Claude through Amazon Bedrock and wants to know whether that parser matches what Bedrock uses.

The answer depends on the endpoint, because Amazon Bedrock has two of them for Claude. The `bedrock-mantle` endpoint, known as Claude in Amazon Bedrock, uses the Messages API at the path `/anthropic/v1/messages` and streams with SSE. The `bedrock-runtime` endpoint works through the `InvokeModel` and `Converse` APIs and uses AWS event-stream encoding.

His SSE-based code lines up with `bedrock-mantle`, provided the model he wants is among those available on that endpoint. If the app calls `InvokeModel` or `Converse` on `bedrock-runtime`, the encoding to handle is AWS event-stream, not SSE.